**To eval my Claude app, can't I just copy the system prompt and model name into a script and call the Claude API from there? It seems far simpler than booting the app.**

It is simpler, but it skips the part of your app that the eval needs to exercise. The runner, the script that feeds each input to the app, shouldn't reconstruct the Claude API call from the system prompt and model string you found in the code. Your retry logic, tool wiring, context assembly and whatever else sits between an input arriving and Claude being called all have to run during the eval. Go through the app instead: its real entry point, its production endpoint with test user IDs, or a thin wrapper that mocks only production side effects.